Archivists at a regional TV station watch a narrow sidebar while an agent tags hundreds of old news transcripts. The agent, built on Claude Opus 4.8, reports as it goes, but its messages run to a paragraph and skip the one thing the archivists want, a count of finished items.

Claude Opus 4.8 provides regular user-facing updates during long agent runs, and their length and contents respond to prompting. When they do not match a use case, the developer should state explicitly what an update looks like and include examples. For this sidebar, the developer might write:

```text
Keep each progress update to one sentence. Give the number of transcripts tagged so far and name any that need a human check.
Example: "Tagged 40 of 300 transcripts; the 1987 flood report needs a check on speaker names."
```